**When a Claude Desktop on 3P chat starts or stops using memory notes**

A Chat conversation may begin with no use of memory notes and pick them up later. In Claude Desktop on third-party (3P) 20.24353.0 or later, this happens when the chat was begun during a memory pause and the user then switches memory on again. The opposite lag is possible too, since a chat that was open before the pause may not drop memory immediately. Apart from that lag, paused memory goes unused in Chat.